**Q: Finance wants to know which Claude usage stays on our bill even after every customer has linked their organization. What should I tell them?**

Name these two request types first. Under Linked billing, the beta feature that lets customers pay for usage in your product through their own Claude organization, your app has to pay for:

- requests inside a message batch (Message Batches)
- requests that use billable code execution features

Claude Managed Agents can't bill a customer either, and your own usage, such as testing and evaluations, must never be charged to one.

One exception changes the picture. If Anthropic has limited your organization to billing customers, paying for a model request yourself isn't an option, and you can't use features that are unable to bill a customer, such as Message Batches.